Sessions that an agent is running come to a stop when that agent is paused on a self-hosted Claude Managed Agents server. A team adopting risk detection, in which Claude reviews sessions for risky behavior, should therefore begin by reading the findings and learning what gets flagged. Enabling the automatic pause option comes after that review.